So that an owner does not have to describe the month-end pack again next month, Anthropic's small-business plugin saves the report definition when a close is published. The pack combines the profit-and-loss narrative and packet produced by the close with the refreshed forecast, and it is delivered as a chat summary followed by a workbook. The skill that assembles it is report-builder, running as Step 3 of close-month.